`ANTHROPIC_SESSION_ID`, `ANTHROPIC_WORK_ID`, `ANTHROPIC_ENVIRONMENT_ID`, `ANTHROPIC_BASE_URL` and `ANTHROPIC_WORK_SECRET` are the five environment variables an orchestrator injects into each per-session container on a Claude Managed Agents self-hosted environment. Four are filled from the `work` item that the work poller yielded, and the base URL is passed through.

| Env var | Value |
|---|---|
| `ANTHROPIC_SESSION_ID` | `work.data.id` |
| `ANTHROPIC_WORK_ID` | `work.id` |
| `ANTHROPIC_ENVIRONMENT_ID` | `work.environment_id` |
| `ANTHROPIC_BASE_URL` | pass through |
| `ANTHROPIC_WORK_SECRET` | `work.secret` |